A bakery's wholesale ordering tool decides that a helper agent is "stuck" after thirty seconds of silence. The timer can't say whether the flour-ordering helper finished its turn or is waiting for someone to approve a tool call.

Claude Managed Agents (beta) reports this directly on the primary thread, the session-level event stream. `session.thread_status_idle` means a thread's agent is awaiting input, and its `stop_reason` says why it stopped:

```json
{
  "type": "session.thread_status_idle",
  "id": "sevt_01ABC...",
  "session_thread_id": "sthr_01DEF...",
  "agent_name": "flour-orderer",
  "stop_reason": {
    "type": "requires_action",
    "event_ids": ["sevt_01XYZ..."]
  }
}
```

Two neighboring events answer different questions. `session.thread_created` announces a new thread and supplies its `session_thread_id` and `agent_name`. `session.thread_status_running` marks a thread starting activity. The timer can go: register the helper on creation, mark it busy on running, and read `stop_reason` on idle.